One line of configuration can open a whole family of branches, so you don't have to list `agent/fix-tests` and each of its siblings separately. On a self-hosted Claude Managed Agents server, you end the entry with a slash and everything beneath it matches, while `main` stays closed. All matched branches accept force pushes too, and only your Git host can block those. The entry belongs in `git.allowed_push_refs`:

```yaml
git:
  allowed_hostnames:
    - github.com
  allowed_push_refs:
    - refs/heads/agent/
```